**Q: Is there a quick lookup of which prompting method fits which need?**

Yes. Anthropic's "Best practices for prompt engineering for 2026" (November 10, 2025) includes a selection table with five pairings:

| Need | Method |
|---|---|
| Specific output format | Examples, prefilling or explicit format instructions |
| Step-by-step reasoning | Extended thinking (Claude 4.x) or chain of thought |
| Complex multi-stage task | Prompt chaining |
| Transparent reasoning | Chain of thought with structured output |
| Preventing hallucinations | Permission to say "I don't know" |

Prefilling controls the start of the response. Extended thinking is Claude's feature for automated structured reasoning, while chain of thought asks for stepwise reasoning in the prompt itself. Prompt chaining divides a task among separate prompts, with each output feeding the next.